**Headers on a plugin entry**

A plugin entry in a Claude Code `marketplace.json` can set `headers` or a `headersHelper` command beside `source`, on Claude Code v2.1.238 or later. Headers set this way are sent with that entry's download only. The entry's `headersHelper`, a command that prints headers as a JSON object, runs only when a user installs or updates that one plugin by itself. This differs from a helper on the marketplace's `url` source, which runs before each catalog fetch and each archive download on the marketplace URL's origin.